**How often do thinking token estimates arrive? I want to use them as a heartbeat.**

*Plan: if no new estimate shows up for a while, cancel the Claude API request and retry.*

There's no fixed rate to build that on. The `estimated_tokens` values that the `thinking-token-count-2026-05-13` beta header adds to `thinking_delta` events come at irregular intervals. A gap between two estimates doesn't mean that the response has stalled, so your watchdog would cancel healthy requests.

To track whether the stream is alive, watch all events. While Claude thinks, the API keeps the stream open with events that carry no text, such as empty `thinking_delta` events, so reset your timer on every event. Use the beta estimates for the progress counter only, and let it hold its last total between updates.